An associate has already produced a write-up on what a company is worth, along with the supporting calculations. He wonders whether the final report rewrites it all, and which files it draws on.

Phase D of Task 5 (Report Assembly) in the initiating-coverage skill, part of the equity-research plugin in Anthropic's financial-services repository, builds Section 4, Valuation Analysis, on pages 31-40. It is a mix of copying Task 3's analysis and inserting data from Excel. For the prose, Claude is told to use the Read tool on `[Company]_Valuation_Analysis_[Date].md`, identify the DCF Analysis (discounted cash flow), Comparable Companies and Price Target sections by their markdown headers, and convert them to Word paragraphs. For the tables, it uses the XLSX skill on Task 3's valuation tabs, which were added to Task 2's model file.